**Our CLAUDE.md has grown to include the API reference, two years of release history and a style guide we keep meaning to adopt. What can go?**

All three can go. In a `CLAUDE.md`, the project instruction file that Claude Code loads into context, four kinds of material aren't worth including:

- Full API documentation, because Claude can read the code directly.
- Changelogs or history.
- Anything already obvious from the file tree.
- Aspirational rules that the team does not actually follow, which is where your unadopted style guide falls.

Use the space for commands, real conventions, a brief architecture note, hard constraints and known gotchas, aiming for under roughly 200 lines.